Anthropic's Claude enterprise solutions page addresses model training under the heading "No model training by default". It states: "Your prompts, data, and results are not used to train our models by default." The commitment is phrased as a default and covers what enterprise customers send to Claude as well as what they get back. The page directs readers to the Trust Center to review Anthropic's data practices.